**Work log: one afternoon with the `claude-api` skill in a Go repository**

The `claude-api` skill is an Agent Skill, a package of reference material that Claude loads when it helps build on the Claude API. This log from a Go developer using Claude Code records when the skill was in play and when it was not.

**13:10.** Asked Claude to refactor a CSV parser. The skill stayed inactive, as it does for general programming. It would also have stayed out of ML or data-science work.

**13:45.** Asked why our Claude API summarizer costs more than planned. A request to build, debug, or optimize something with the Claude API, an Anthropic SDK, or Managed Agents activates the skill automatically, so it loaded with no command from me.

**14:20.** Started tuning prompt caching in the request builder. Adding, changing, or tuning a Claude feature in a file is a trigger in its own right. The features that count are prompt caching, adaptive thinking, compaction, tool use, batch, files, citations, and memory, and editing a model reference counts too. For caching on the Messages API, the skill covers three things: designing a prompt prefix that stays stable, placing breakpoints, and auditing for silent invalidators, meaning changes that break the cache without announcing themselves.

**15:30.** The nightly summaries need no live response, so I looked at offline batch processing. The skill covers it, and batches run at 50 percent cost.

**16:05.** Opened a fresh session and wanted the skill loaded for certain, so I invoked it by hand with plain prose after the command:

```text
/claude-api review the batch code for the nightly summaries
```

Typing `/claude-api` works wherever the skill is installed. It can be sent bare, with a subcommand, or with free-form text like this.